**claude.ai-created Admin API keys: no expiry, no personal owner**

An Admin API key created in claude.ai is a credential that lets code call the Admin API for a Claude Enterprise organization. Its owner is the organization, not the individual who generated it, and it does not expire. If the creator is later removed from the organization, or deprovisioned through the identity provider, that person's own access ends while the key goes on working.